**Q: How should Claude list an account when the only name match is a power-of-attorney agent or some other non-owner?**

In the Claude for Financial Advisors plugin, the rules for account-only systems (those that record accounts and owners but no households, such as custodians) handle this where the system gives each person's role. An account whose only match is someone with authority but no ownership is to be listed apart from the others. The role goes beside the name, in this form:

```
[name] is [role] on this account, not an owner
```

Claude is also told never to present that account as the household's own. An agent under a power of attorney and a view-only contact are both examples of such a non-owner.